**Wanting an advisor or a workflow run on Bedrock**

Two designs have to be dropped when Claude Managed Agents (beta) run on Amazon Bedrock: an agent that consults an advisor model mid-turn, and an agent that launches background workflow runs. Bedrock has no advisor models, and workflow runs need a `multiagent` type that Bedrock does not take. Delegation to a fixed list of agents remains possible through the single type accepted on that platform, `{"type": "coordinator", "agents": [...]}`.